Making a write to connector data in a Claude Enterprise organization takes one particular scope, or named permission: `write:connector_requests`. Reading is open to more scopes, since `read:connectors`, `read:org_audit`, or `read:compliance_org_data` will each be accepted. These are the scope rules for the Admin API's connector endpoints, a beta that Anthropic announced on December 9, 2026 and that leaves out HIPAA organizations.